An IT analyst at an insurance company is writing a help-desk note for reviewers and needs to list what they will see when something breaks.

The error handling of the prior-auth-review-skill, in Anthropic's anthropics/healthcare repository, gives him several entries. If Subskill 2 (Decision & Notification) is invoked without `waypoints/assessment.json`, Claude tells the user to complete Subskill 1 (Intake & Assessment) first, since that stage produces the file. If the waypoint files that store each stage's output cannot be written, Claude displays an error with the file path, checks permissions and disk space, and offers a retry. If required MCP connectors are unavailable, the error lists the missing ones. The skill requires three connectors: CMS Coverage, ICD-10 and NPI.

For all errors, the skill asks for clear, actionable messages and options for resolving the problem.